**Pre-send checklist: a merger model under audit-xls**

This checklist draws on audit-xls, the spreadsheet-audit skill that Anthropic publishes in the earnings-reviewer plugin of its anthropics/financial-services repository.

**Set the scope to model.** Of the skill's scopes, model is the deepest and the only one where integrity checks run. The skill recommends it for merger, discounted cash flow (DCF), leveraged buyout (LBO), 3-statement, comps (comparable companies) or any integrated financial model ahead of delivery to a client or investment committee (IC). Before those checks, Claude is told to identify the type from DCF, LBO, 3-statement, merger, comps or custom.

**Look for the five merger bugs.**
- [ ] Does accretion/dilution, the deal's effect on earnings per share, use the right share count? The listed error confuses pre-deal and post-deal shares.
- [ ] Are synergies phased in?
- [ ] Does the purchase price allocation balance?
- [ ] Is foregone interest on cash included?
- [ ] Do transaction fees appear in sources & uses?

**Test the income statement.**
- [ ] Share count ties to the dilution schedule, which covers options, converts and buybacks.
- [ ] The revenue build ties to segment or product detail.
- [ ] Pre-tax income × tax rate gives tax expense, with allowance for deferred tax adjustments.

**Test the balance sheet.**
- [ ] Goodwill and intangibles flow from the acquisition assumptions, a check the skill applies to M&A models.
- [ ] Total Assets equal Total Liabilities + Equity in each period. A gap must be sized per period and traced to where it breaks.
- [ ] Retained earnings (RE) satisfy Prior RE + Net Income − Dividends = Current RE.